**Q: We repointed a model alias in our LLM gateway to a different model. Now older Claude Desktop on 3P conversations trigger a `400` about an invalid signature. Related?**

Yes. On models with preserved thinking, a conversation that began before the change sends the earlier model's thinking blocks to the new model. The provider can answer with a `400` whose message says that a thinking block's signature is invalid. Forward that status code and error body unchanged, so that the session removes the earlier thinking blocks and retries.

One version difference applies. Before Claude Desktop 19.28495.1, a conversation that a user reopens after the alias change leaves those blocks out, provided that your gateway's responses name the model behind the alias.